The beta header `experimental-claude-tag-2026-10-21` identifies the beta release of the Claude Tag API. That API includes the endpoints that read and replace the GitHub repositories of a Claude Tag Bundle, which is the object that can give Claude access to repositories wherever it is attached in Slack. Availability is limited by plan: the Claude Tag API is open to Claude Enterprise organizations only, so an organization on any other plan can't use these repository endpoints.